Niteshift says that a team needs to set up its cloud agent platform once, after which the dev environment is standardized for that team. By the company's account, any changes or optimizations then immediately benefit every team member, whether technical or not. Niteshift is powered by Claude and listed in the Claude Marketplace.